A developer who runs Claude Managed Agents sessions in a `self_hosted` environment supplies a worker that executes the file and bash tools, and might expect web requests to leave from that worker as well. They do not. Searching the web and fetching a URL always happen on Anthropic's servers, in self-hosted and `cloud` environments alike. The tools that behave this way are `web_search` and `web_fetch`, both part of `agent_toolset_20260401`.